**A global switch to silence thinking errors is the wrong fix**

After seeing prefix check 400 errors on Claude Fable 5.2, a team considers making the API discard invalid thinking in every conversation. That hides the errors, and discarding thinking has a cost. The intended recovery is narrower: mark the conversation that failed, and ask for invalid blocks to be dropped on its later requests only. Each of those requests must carry the option, since it acts on one request at a time. The value is `"drop_block"` for `thinking.block_binding.prefix_mismatch_behavior`, available with the beta header `thinking-binding-controls-2026-08-01`.